An imaging core's systems administrator is drawing a diagram of how data moves when researchers use Claude to run predictions on whole-slide scans. She needs to label the arrows for the large image files going up and the result files coming back.

For the Strand AI connector for Claude, which predicts protein-marker channels from H&E histology slides, Strand AI's listing states that slide and result bytes transfer directly between the client and Strand AI-managed storage. On her diagram, the upload of a whole-slide image runs from the client to Strand AI's storage, and the download of results, in OME-Zarr or OME-TIFF format, runs from that storage back to the client. The same direct path applies in both directions. Slides sent this way must be de-identified.